**Q: I assumed Owners and Admins in our Claude org are safe from SCIM removals since they're privileged accounts. I only need to map groups for regular users, right?**

That assumption would cost those people their membership. Owner and Admin roles in a Claude organization are not exempt from SCIM reconciliation, the sync against your Identity Provider (IdP). Each Owner and Admin has to be in an IdP group that is mapped to a role, or they will be removed when SCIM group mappings are enabled. Only the single Primary Owner is skipped by the sync. Put your Owners and Admins into role-mapped groups before turning the mappings on.